**The `data_source_id` parent in the Notion API**

`data_source_id` is the Notion API parent type that marks a page as a database row. A database in Notion is a container, and each of its data sources owns a schema and rows, so a row's parent points at a data source. The notion-api skill in Anthropic's claude-tag-plugins repository says to use this parent when creating rows.

```json
{"type": "data_source_id", "data_source_id": "..."}
```